**`error_count` after `addPlugins`**

`error_count` in the result of the TypeScript Agent SDK's `reloadPlugins()` is the number of errors from loading plugins. When the call resolves without `held: true` and a folder from `addPlugins` is absent from `result.plugins` because it doesn't exist or its plugin failed to load, `result.error_count` is `1` or higher. The folder belongs to the session despite the failure. Repair it, then call `reloadPlugins()` again without naming it in `addPlugins`. The option requires Agent SDK v0.3.301 or later and Claude Code v2.1.301 or later.